**Q: My Go code won't compile when I fetch a plugin with `client.Organization.Plugins.Get(ctx, pluginID)`. What's missing, and how would I fetch all of our plugins instead?**

A: The third argument is missing. In the Anthropic Go SDK (anthropic-sdk-go), `client.Organization.Plugins.Get` takes a context, the plugin ID string, and a query of type `anthropic.OrganizationPluginGetParams`. It sends GET /v1/organizations/plugins/{plugin_id} and returns `*anthropic.Plugin`. To read the organization's plugins as a collection, use `client.Organization.Plugins.List`, which has no ID argument and takes an `anthropic.OrganizationPluginListParams` query. That call sends GET /v1/organizations/plugins and returns `*pagination.PageCursor[anthropic.Plugin]`, a cursor-paginated result.

```go
plugin, err := client.Organization.Plugins.Get(ctx, pluginID,
	anthropic.OrganizationPluginGetParams{})

page, err := client.Organization.Plugins.List(ctx,
	anthropic.OrganizationPluginListParams{})
```